**PKCE verifier in MCP connector authorization for Claude's Office add-ins**

A PKCE (Proof Key for Code Exchange) verifier is the secret that makes an authorization code redeemable when Claude's Office add-ins authorize an MCP connector. The add-in generates a random verifier locally, sends only its SHA-256 hash to the identity provider when sign-in starts, and keeps the verifier in browser session storage. The token endpoint rejects any exchange that does not present the original verifier, so the code on its own cannot be turned into an access token.